In some Claude Team and Enterprise organizations, every user can open the Desktop Extension directory and install 10x Genomics in the Claude Desktop App without an Organization Owner adding it first. That is the case when the organization does not restrict desktop extensions. An Owner can verify it by going to Admin settings > Connectors, opening the "Desktop" tab, and seeing that "Allowlist", the toggle for the Desktop Extension Allowlist, is off.